**How to set up Claude Tag as an admin**

Claude Tag is Anthropic's product for working with Claude as a teammate in Slack. It was announced in beta on June 23, 2026, for Team and Enterprise customers, so an admin should first confirm that the organization has one of those account types.

Anthropic names three setup tasks for admins:

1. **Pair Claude Tag with a Slack workspace.** The workspace is the organization's space in Slack, where its channels live.
2. **Grant access to tools.** Claude Tag is designed to be connected to a team's tools, data and codebases.
3. **Set a monthly spend limit.** The limit is defined per month, and the admin is the one who sets it.

Channel access is also a choice. The team gives Claude access to the Slack channels it selects. That selection shapes what Claude draws on, because Anthropic says that in Claude Tag, Claude remembers relevant context from the channels it is in. Anthropic also says Claude can plan tasks for later.

**If the organization already uses Claude in Slack.** That existing app is being replaced by Claude Tag. Anthropic's June 23, 2026 announcement described migration as something admins choose to do: they could opt in to migrate within 30 days.